`user:write`, a Zoom classic OAuth scope, carries the description "View and manage your user information". The Zoom plugin's classic scopes reference in anthropics/knowledge-work-plugins associates it with user-management APIs, including Create users, Update a user, Delete a user, Update user status, Update user settings, Update a user's email, Update a user's password, Update a user's presence status, Bulk update features for users and Revoke a user's SSO token.